**Design note: adding Claude Code security review to our pull requests**

*Goal.* We want code checked for vulnerabilities before it is merged, by a process that is the same for everyone on the team. The Claude Code security review GitHub action provides that consistent process.

*Behavior.* Once the action is installed and configured, opening a new pull request triggers it automatically. It examines the code changes for security vulnerabilities, applies filtering rules, and posts its results as inline comments on the pull request. The comments cover identified concerns and recommended fixes.

*Setup.*

1. Navigate to the repository's GitHub Actions settings.
2. Work through the installation guide at https://github.com/anthropics/claude-code-security-review.
3. Configure the action according to our security requirements.

*Tuning.* A false positive is a reported concern that is not a real vulnerability. The action's filtering rules exist to reduce these, and they are customizable. We can match the action to our security policies in two further ways: by setting specific rules for our codebase, and by adjusting sensitivity levels for different vulnerability types.

*Limits.* Claude Code's automated security reviews help developers identify and fix vulnerabilities before production, and they find many common ones. They are a complement to existing security practices and manual code reviews, not a substitute. Human reviewers therefore keep their current role on each pull request, and the action's comments are an additional input to their review.